**I like the look of a dark banner with white lettering at the top of a handout. Does Anthropic's lesson differentiation skill make headers that way?**

No. The `k12-lesson-differentiation` skill, from the anthropics/k12-teacher-skills repository, instructs Claude to set titles and table headers on printable pages in dark text and never as white text on a filled bar. The reason it gives is practical: a filled bar photocopies as a black block. The same rules set a minimum size for body text of 12 point. A label on a writing space, meaning an area where students write, must be the same size as the question it answers.